Seven models, none from the Claude Fable or Claude Mythos families, make up the shortest platform list for effort, the parameter that trades thoroughness for token efficiency. Three are Opus models (Claude Opus 5.5, 5 and 4.8), three are Sonnet models (Claude Sonnet 5.6, 5.5 and 5), and one is Claude Haiku 5.5. Left off are Claude Opus 5.6, 4.7, 4.6 and 4.5, along with Claude Sonnet 4.6. This Messages API list belongs to Microsoft Foundry (hosted on Azure).